Forty outside contributors can commit to the repository behind a community bird-sighting map. Its coordinator notices a `.claude/skills` directory that she didn't write and hopes that one configuration switch will hide it from the agent.

The switch she has in mind is `git.repository_skills` in self-hosted Claude Managed Agents, and it does less than she hopes. Setting it to `false` only stops the server from pointing agents to the repository's skills. Agents can always read those skills, whatever the value.

This matters because the skills in `.claude/skills` are a way to instruct the agent, and anyone who can commit to the repository can use it. The safeguard is to look at people, not the setting: she checks who can commit to the bird-sighting repository before she attaches it to a session.